The `estate-and-tax-brief` skill in Anthropic's Claude for Financial Advisors plugin directs Claude to query a household's CRM "at both grains": the notes, tasks and events on the household record itself, and those on each person contact. It explains the rule with Wealthbox, where a household is itself a contact with its own id and the same list calls run against it. Estate items are routinely linked to that household record rather than to either spouse, so a lookup limited to person contacts silently misses them.